Organizations with HIPAA readiness, or with another regulated configuration, begin with one of Claude's sharing settings switched off by default. Sharing a plugin with specific colleagues follows that setting, so it is affected by the same default. The setting in question is skill sharing, which Anthropic uses to govern plugin sharing with people on Team and Enterprise plans.